**Q: I've written a lot of Claude Code permission rules. I assume wildcards in the tool name work identically for allow rules and deny rules?**

They don't. Claude Code 2.1.166 added glob pattern support in the tool-name position of deny rules. For example, this pattern as a deny rule denies all tools:

```
"*"
```

Allow rules are stricter: they reject non-MCP globs, so the same pattern can't be used there to permit everything. The release also added a check for deny rules. If a deny rule names a tool that Claude Code doesn't recognize, you get a warning at startup.